128,000 tokens is the largest `max_tokens` value that a batch request can send to Claude Opus 5.6. Anything higher produces an error, so batch code migrated from an earlier model needs its value brought down to that number or below. Sending the beta header `output-300k-2026-03-24` makes no difference to this limit, because Claude Opus 5.6 lacks the feature that the header enables, called extended batch output.